Claude's token counting feature reports how many tokens a message contains while the message is still unsent. On the Claude API it is reached through the `messages/count_tokens` method. Three uses stand out: managing rate limits and costs proactively, making model routing decisions, and optimizing a prompt to a specific length. The number it returns is an estimate of input tokens, so the figure recorded when the message is actually created might differ by a small amount.